Cowork's **Restart from here** sends the whole message again with nothing changed. That matters after a denial from Inference hooks, the Claude Enterprise feature in which an organization's AI security server allows or denies requests before inference, because the denied content is submitted once more. Editing is available as an alternative when the denied message is the user's latest one. The edit has its own limit: it resends attached files. For content in a file or an earlier message, the user selects **New task**.